**Q: I didn't approve the portfolio save in `/pre-meeting`, and the prep doc never mentions the missing risk analytics. Why the silence, and where is it explained?**

That silence is deliberate. When analytics from the portfolio analytics platform are left out because the advisor didn't agree to a save, the `/pre-meeting` skill in Anthropic's Claude for Financial Advisors plugin keeps the whole document quiet about it, including the Data Note, the Executive Summary and Portfolio Review. The skill's reasoning is that a line about them would tell a reader something is still owed when nothing is. The only explanation is one line in Claude's closing chat message, which tells you that the analytics run only on a saved portfolio and what saying yes would do.